**Q: My system prompt opens with a header line containing the current timestamp, but the `cache_control` marker is way down on the static part. The marker only caches that static block, so I'm fine, aren't I?**

Unfortunately not. In the Claude API, a `cache_control` marker doesn't cache its own block in isolation. It sets a breakpoint whose key covers the exact bytes of the whole rendered prompt up to that point, and your header line is among those bytes. A timestamp interpolated into the system prompt header makes everything after it uncacheable, regardless of where the markers are.

The rule for prompt caching is that stable content must physically precede volatile content in the rendered prompt. Remove the timestamp, or move it to the very end of the prompt so the static text comes ahead of it.